**Worked example: a frontend and a backend repository in one Managed Agents session (Java)**

Suppose an agent built on Claude Managed Agents has a task that spans two codebases, `https://github.com/org/frontend` and `https://github.com/org/backend`. One session can serve both, because a session may mount several GitHub repositories. Each repository is a separate session resource, meaning an item attached to the session, and each has its own URL, mount path and authorization token. The Java SDK exposes these sessions under `client.beta()`.

First, pick the mount paths: `/workspace/frontend` for the first repository and `/workspace/backend` for the second. Second, describe each repository with the builder of `BetaManagedAgentsGitHubRepositoryResourceParams` (from `com.anthropic.models.beta.sessions`), calling `.url(...)`, `.mountPath(...)` and `.authorizationToken(...)`. Third, wrap each built object in `SessionCreateParams.Resource.ofGitHubRepository(...)` and gather the wrapped values with `List.of(...)`.

```java
import com.anthropic.models.beta.sessions.BetaManagedAgentsGitHubRepositoryResourceParams;
import java.util.List;

var resources = List.of(
    SessionCreateParams.Resource.ofGitHubRepository(BetaManagedAgentsGitHubRepositoryResourceParams.builder()
        .url("https://github.com/org/frontend")
        .mountPath("/workspace/frontend")
        .authorizationToken("ghp_your_github_token")
        .build()),
    SessionCreateParams.Resource.ofGitHubRepository(BetaManagedAgentsGitHubRepositoryResourceParams.builder()
        .url("https://github.com/org/backend")
        .mountPath("/workspace/backend")
        .authorizationToken("ghp_your_github_token")
        .build()));
```

Both entries here use the same placeholder token, yet the token is still set once per repository, since it is a field of the resource. The list describes resources for session creation, the step at which `client.beta().sessions().create(...)` attaches repositories. The wrapper belongs to this list form. For a single repository, the params object goes straight into `.addResource(...)` on the `SessionCreateParams` builder.